Oracle's official command-line interface for its AI Data Platform (AIDP) is the `aidp` CLI. One Claude Code plugin that runs through this tool is listed in the Claude plugin marketplace with the statement "Runs via the official Oracle aidp CLI." That plugin, also made by Oracle, is called the Oracle AI Data Platform Workbench Engineer Agent.